**Our network team is asking what the Claude Code CLI needs to reach for Claude for Government. What do I tell them?**

Give them two requirements. The Claude Code command-line tool must reach the Claude for Government gateway address over HTTPS on port 443. That address is the value of `forceLoginGatewayUrl` in the device's managed settings, in the form `https://<claude-for-government-host>/gateway-api`. An agency that reaches Claude for Government on a hostname of its own should ask its Anthropic representative which address to use.

The second requirement concerns the user's browser, which must reach the sign-in hosts. These are the same sign-in hosts that Claude Desktop needs for Claude for Government. Opening only the gateway address is therefore not enough. Claude Code is in early access in Claude for Government.